**We just ran our first multi-session conference on Zoom Events, and my manager wants turnout for the keynote alone. I figured the event attendance report is the only attendance report there is. Am I wrong?**

Yes, the Zoom Events API has a separate attendance report for a single session. For the keynote, call the session endpoint with its session ID:

```
GET /zoom_events/events/{eventId}/reports/sessions/{sessionId}/attendance
```

The event-level counterpart returns the event attendance (Live or Lobby) report:

```
GET /zoom_events/events/{eventId}/reports/event_attendance
```

If your manager also asks about sign-ups, a third endpoint returns the event registrations report:

```
GET /zoom_events/events/{eventId}/reports/ticket_registration
```

All three paths are relative to `https://api.zoom.us/v2`, and their operation IDs are `SessionAttendanceReport`, `EventAttendanceReport` and `EventRegistrationsReport`, in that order.